Encrypting, decrypting, generating a data key and describing the key are what Claude Platform on AWS is allowed to do under the sample AWS KMS policy for a customer-managed encryption key (CMEK). The grantee is the service principal `aws-external-anthropic.amazonaws.com`; never substitute a name sent over email or chat. `kms:Encrypt`, `kms:Decrypt` and `kms:GenerateDataKey` go in `AllowClaudePlatformOnAWSCrypto`, which uses the same `Resource` and `ArnLike` values as the statement below plus a compartment ID check. The fourth action gets its own statement:

```json
{
  "Sid": "AllowClaudePlatformOnAWSDescribe",
  "Effect": "Allow",
  "Principal": {
    "Service": "aws-external-anthropic.amazonaws.com"
  },
  "Action": "kms:DescribeKey",
  "Resource": "*",
  "Condition": {
    "ArnLike": {
      "aws:SourceArn": "arn:aws:aws-external-anthropic:*:<AWS_ACCOUNT_ID>:workspace/*"
    }
  }
}
```